Architecture transformation, as Anthropic's Code Modernization Playbook describes it, is the move from monolithic, on-prem structures to microservices and cloud-native patterns. The playbook says this shift allows system components to be scaled and deployed independently. A team can then update customer-facing features without putting core transaction processing systems at risk. Development teams can also work autonomously, free of the coordination overhead that monolithic systems require.